A developer building a research workflow for a fund wonders which errors to watch for in machine-drafted notes on quarterly results. One possibility troubles him most: management quotes that read well but come from a call held several quarters ago.

That error is flagged in the earnings-analysis skill, part of the earnings-reviewer agent plugin in Anthropic's GitHub repository anthropics/financial-services. The skill names as a common mistake "Using outdated earnings calls from training data instead of searching for the latest." Training data is the material a model learned from, and the skill warns that it is outdated. Its remedy is to tell Claude to search for the latest earnings and not rely on training data. Claude must also verify that the release date is within 3 months of today and that the transcript date matches the release date, which gives the developer two dates to check.